**When the Automations.app attribution plugin splits branded paid search from organic, it forces every query into one side or the other, correct?**

No, unknown query buckets are preserved. The relevant skill in the Attribution PPC & Organic - Automations.app plugin, listed in the Claude marketplace, is `attribution-brand-cannibalization`. It is intended for cases where the overlap between brand PPC (pay-per-click) and organic search is the question. As its listing describes it, the skill separates brand paid and organic search intent using two inputs: approved query classification and aggregated keyword reports. Queries that sit in an unknown bucket stay in that bucket. The skill is one of the plugin's 16 read-only skills.